**Java question: `SseException` or `AnthropicServiceException` for a method that streams from the Claude API?**

Pick by how much you want in one block. `SseException` catches only an error event that arrives inside a stream. `AnthropicServiceException` catches those events and also every error response, such as a 400 or 429. Both are in `com.anthropic.errors`.

To treat the two situations differently, use both, narrower first:

```java
} catch (SseException e) {
    // error event inside the stream
} catch (AnthropicServiceException e) {
    // error response
}
```

If the handling is identical, `AnthropicServiceException` alone does it. A connection failure, client timeout, or mid-stream drop is a separate matter and needs `AnthropicIoException`.